**What skills will I actually come away with?**

*I've used chatbots for a while and I'm skeptical of courses that only teach prompt tricks. What does Claude Academy's AI Fluency for Scientists say I'll be able to do when I finish?*

AI Fluency for Scientists (beta) on Claude Academy sets out three abilities. First, you learn to get help analyzing sensitive data while keeping the data itself unshared. Second, you learn to request answers that can be checked, where the code, the assumptions and the sources are all shown. Third, you learn to hand an entire workflow over to an AI and then test whether its result deserves your trust. Two of the three, then, concern verifying what the AI produces.